**Where a Zoom OAuth token request goes**

Whatever the grant type, the token step of Zoom OAuth goes to one address, `https://zoom.us/oauth/token`. Authorization is a separate step with a separate address, `https://zoom.us/oauth/authorize`. Because the two are easily confused, the Zoom plugin's team-chat skill in Anthropic's knowledge-work-plugins repository includes this OAuth URL split in its list of common pitfalls.